The call-prep skill in the Common Room plugin researches every external attendee of a call by following the plugin's contact-research skill. It concentrates on four things about each person: their role and influence in the buying process, their own activity, recent signals of their current priorities, and their Spark persona when one is available. Spark is one of the research sources, alongside RoomieAI, that the plugin's README lists among Common Room's signal data.